Text messaging and faxing on Zoom Phone sub accounts are handled by APIs such as Post SMS message, Get SMS by message ID and Get account's SMS sessions, with List SMS campaigns and Assign a phone number to SMS campaign for campaigns. Fax work uses Download fax file, Get account's fax logs and Get extension's fax logs. In the scope listing kept by the partner-built Zoom plugin in Anthropic's knowledge-work-plugins repository, these APIs are associated with Zoom's classic OAuth scope `phone:master`.